**Update Workspace across the Claude API, AWS and Google Cloud**

Update Workspace has curl examples for the Claude API, Claude Platform on AWS and Google Cloud (Anthropic managed). All three send `Content-Type: application/json`, `anthropic-version: 2026-10-21` and this body:

```json
{
  "display_color": "#6C5BB9",
  "external_key_id": "ekey_01SDCCSbTxrXDpWc1phhtcfK",
  "name": "Workspace Name",
  "tags": {
    "env": "prod",
    "team": "platform"
  },
  "user_profile_id": "uprof_01SDCCSbTxrXDpWc1phhtcfK"
}
```

Only the URL, the authentication and the AWS-only `anthropic-workspace-id` header vary. Each body field is optional. Once set, `external_key_id` (which requires CMEK, customer-managed encryption keys, to be enabled) and `user_profile_id` cannot be replaced or removed. On AWS, the value for an AWS KMS key is its ARN.